If your tooling counted on the Claude Skills API refusing to remove an Agent Skill that still had versions, add your own check before you migrate. That refusal, a 400 error returned while any version of the Skill exists, belongs to the beta behavior. In the current API the same request succeeds and takes all versions with it. The call in question is `DELETE /v1/skills/{skill_id}`, and what changes its outcome is removing the `skills-2025-10-02` beta header from your requests.